While browsing Anthropic's `anthropics/claude-cookbooks` repository, a technical writer comes across a folder named after a company he doesn't know. His manager wants one accurate sentence on what that company does. The company is Deepgram, and the README at `third_party/Deepgram/README.md` supplies the description.

That README calls Deepgram "a foundational AI company providing the speech-to-text, text-to-speech, text-to-text and language intelligence capabilities you need to make your data readable and actionable by human or machines."

The writer can therefore report four capabilities: speech-to-text, text-to-speech, text-to-text and language intelligence. The stated purpose is to make data something that people or machines can read and act on. Since the wording is the README's own, he attributes it to the Deepgram README in the Claude Cookbooks. The company's site is deepgram.com.